**Q: Timing numbers for my Claude app bounce around between runs. How do I compare two setups honestly?**

A: Follow four noise rules when an eval hill-climb has a latency goal:

1. Interleave the configurations being compared, instead of running all of one and then all of the other.
2. Run three full passes for the configuration you keep, and three full passes for the baseline it is compared with.
3. Hold the measuring client and path fixed.
4. Report an inconclusive result as "can't tell".

A latency difference between two configurations of a Claude-powered app counts only if it clears these rules. Timed runs should also use a fixed concurrency, not the highest the runner allows.